Tier limits, the edge limit and visual-token limit of a Claude model's resolution tier, are inputs when you recompute the size of the image Claude processed. The standard tier uses 1568 for both; the high-resolution tier uses an edge limit of 2576 and a token limit of 4784. Supplying the other tier's values raises no error. The calculation simply returns incorrect resized dimensions, and every coordinate you rescale with them moves silently. Always take the limits from the model that actually served as the target of your Claude API call.